200 MB and 20,000 files are the two numbers to check when building a plugin for Cowork. The 200 MB figure applies to the uncompressed contents, so a compressed archive under that size may still exceed it once unpacked. The 20,000 figure counts files in a single package. Both values are the default limits for Cowork plugin packages.